`budget_tokens` belongs to extended thinking, the manual thinking mode of earlier Claude models. Claude Mythos 5 has a different thinking mode. Its mode is adaptive thinking, always on, in which the model decides how much to think and the effort parameter steers it (default `high` on the Claude API). Claude Mythos 5 is available only to organizations verified through Anthropic's verification programs.